A product manager must pick an AI model for translating shop content and needs a fair way to compare vendors. Reversia, a Shopify translation platform, offers a worked example. When its team decided to rebuild the translation layer on a large language model (LLM), it ran a structured benchmark across multiple providers. Each model was tested side-by-side on real merchant content and across multiple language pairs. Reversia judged them on four quality criteria: translation quality, contextual understanding, tone consistency, and the ability to handle glossary rules and HTML structure. In Reversia's benchmark, Claude scored highest on all four, according to Anthropic's case study of the company. At the time of that case study, Reversia's primary translation model was Claude Sonnet 4.6.